`tokenCache` is the in-memory object that holds the Zoom access token in the Node.js example of the Zoom plugin's REST + webhooks chaining guide. After a token exchange, its expiry is set to the current time plus `expires_in * 1000` milliseconds. The stored token is reused only until 60 seconds (60,000 ms) before that expiry; past that point a new one is fetched.

```js
const tokenCache = { accessToken: '', expiresAt: 0 };

if (tokenCache.accessToken && now < tokenCache.expiresAt - 60_000) {
  return tokenCache.accessToken;
}
```